Duplicates keep piling up in a translation agency's tracking sheet. An attestation disappears from the results for a few days, its stand-in record is closed, and when it comes back the script creates a second record.

The fix is one rule in the daily Security posture check, which compares stored Activity Feed activities from Claude Platform's Compliance API with the Security posture endpoint's current results. A row 10 placeholder represents an attestation that the response shows without a matching stored activity, and it is resolved after two runs in a row do not show the attestation. If the attestation shows again, reopen the same placeholder. Row 10 placeholders are keyed on the control and `attested_at`, so the script should look up that pair among its resolved placeholders before it creates anything.